An AWS access key ID, a secret access key and a session token are the credentials used in the curl example that lists a Managed Agents session's resources on Claude Platform on AWS. Three arguments put them to work:

```bash
--aws-sigv4 "aws:amz:$AWS_REGION:aws-external-anthropic" \
--user "$AWS_ACCESS_KEY_ID:$AWS_SECRET_ACCESS_KEY" \
-H "x-amz-security-token: $AWS_SESSION_TOKEN"
```

The key ID and secret are joined by a colon, and the token goes in its own header. This method is AWS SigV4 signing, applied here to the beta List Session Resources endpoint.